**A queue worker stuck on one conversation**

A background worker keeps requeuing a failed Claude Sonnet 5.6 call, and every attempt returns the same 400 about a thinking block's signature. Waiting won't help, because an unchanged body never clears this error. The worker has to send something different: a history with thinking blocks stripped, tried once, or the request with `prefix_mismatch_behavior: "drop_block"` and the beta header `thinking-binding-controls-2026-08-01`. Afterwards, the code that altered the system prompt, tools or earlier messages needs correcting. These symptoms identify the Claude API's "bound to a different conversation" error.